Knowing which cloud provider a customer uses makes it possible to generate a fix suited to that customer, such as a solution template or a specific AWS CLI command. The trust management company Vanta was already tracking that information. According to its VP of Engineering, Iccha Sethi, one engineer noticed this, and the insight became the basis for the tailored remediation that Vanta now generates automatically with Claude.